**How to fetch one memory version from the Claude API with curl**

A memory version is one entry in the change history of a memory kept in a Claude API memory store. The beta endpoint that reads one is `GET /v1/memory_stores/{memory_store_id}/memory_versions/{memory_version_id}`.

1. **Collect two IDs.** The path needs `memory_store_id`, which identifies the store holding the version and begins with `memstore_`, and `memory_version_id`, which identifies the version you want and begins with `memver_`. Put them in the shell variables `MEMORY_STORE_ID` and `MEMORY_VERSION_ID`.

2. **Set the headers.** Three optional headers are accepted: `anthropic-version`, `anthropic-beta` (an array of beta names), and `anthropic-workspace-id`. The request below sends `2026-10-21` as the version and `agent-memory-2026-07-22` as the beta name, and it authenticates with your API key as a bearer token.

3. **Send the request.**

```bash
curl https://api.anthropic.com/v1/memory_stores/$MEMORY_STORE_ID/memory_versions/$MEMORY_VERSION_ID \
    -H 'anthropic-version: 2026-10-21' \
    -H 'anthropic-beta: agent-memory-2026-07-22' \
    -H "Authorization: Bearer $ANTHROPIC_API_KEY"
```

4. **Read the result.** A 200 response carries a single `BetaManagedAgentsMemoryVersion` object.

The command sets no `view` query parameter. That optional parameter decides whether the version's `content` is included in the response, and on retrieve operations such as this one it defaults to `full`. List, create, and update operations behave differently: their default is `basic`.